# Spot the bugs: OpenTelemetry console tracing with the Anthropic Go SDK

The program below should print spans to the console, nest the Anthropic Go SDK span under an application span, let Claude API spans join the trace, and tag the call with conversation ID `"conv_42"`. It misses in five places.

```go
exporter, _ := stdouttrace.New(stdouttrace.WithPrettyPrint())
provider := sdktrace.NewTracerProvider(sdktrace.WithSyncer(exporter))
otel.SetTracerProvider(provider)
client := anthropic.NewClient()

_, span := otel.Tracer("my-service").Start(ctx, "summarize_issues")
defer span.End()
message, err := client.Messages.New(ctx, params)
```

**Answers**

1. The error from `stdouttrace.New` is thrown away and should be checked.
2. Nothing shuts the provider down. `defer provider.Shutdown(ctx)` belongs after its creation.
3. Only the tracer provider is registered. Without a propagator as well, the SDK sends no `traceparent` header, and Claude API spans cannot join the trace.
4. The context returned by `Start` is discarded. That context is the one the SDK call needs for its span to nest under `summarize_issues`.
5. The conversation ID is absent. It goes after `ctx` and `params` as a request option.

**Corrected version**

```go
exporter, err := stdouttrace.New(stdouttrace.WithPrettyPrint())
if err != nil {
    panic(err)
}
provider := sdktrace.NewTracerProvider(sdktrace.WithSyncer(exporter))
defer provider.Shutdown(ctx)
otel.SetTracerProvider(provider)
otel.SetTextMapPropagator(propagation.TraceContext{})
client := anthropic.NewClient()

ctx, span := otel.Tracer("my-service").Start(ctx, "summarize_issues")
defer span.End()
message, err := client.Messages.New(ctx, params, option.WithOpenTelemetryConversationID("conv_42"))
```

The setup now runs in the full sequence: exporter, provider, deferred shutdown, provider registration, propagator registration and client. The original `defer span.End()` was already right and stays.